The Chatbase MCP server, which connects Claude to the Chatbase customer support platform, has six tools for knowledge sources. A knowledge source is material an AI support agent is trained on, such as links, text or Q&A. The tool names cover listing, fetching, summarizing, creating, updating and deleting sources, and delete is off by default.

```
chatbase_list_sources
chatbase_get_source
chatbase_get_sources_summary
chatbase_create_source
chatbase_update_source
chatbase_delete_source
```